**Q: I'm new to building MCP servers. If my tool rejects what the model sent, can the model actually figure out the problem and try again by itself?**

Yes, under one condition. SEP-1303, a Final proposal for the Model Context Protocol (MCP) created 2025-08-05, observes that language models can learn from the error messages of tool input validation and send a new `tools/call` request, the request that invokes a tool, with corrected parameters. That works only when the feedback arrives in the model's context window.

In the proposal's example, a `book_flight` tool rejects "12/12/2024" with a tool result marked `isError: true` and the text "Dates must be in the future. Current date is 08/08/2025". The model then retries with "12/12/2025". The SEP is a historical record, and the current specification governs.